The numbers in a regional sales report at a dental-supplies marketplace are too high, and the cause turns out to be test accounts. The developer is puzzled, because the instructions that Claude was using do mention excluding them.

A rule in an Agent Skill on Claude Platform can be present and still get missed by Claude B, the instance using the Skill. The fix starts with Claude A, the instance that helps refine it. She shares the current `SKILL.md` and says what she saw:

```text
I noticed Claude B forgot to filter test accounts when I asked for a regional report. The Skill mentions filtering, but maybe it's not prominent enough?
```

Claude A might recommend reorganizing so that rules stand out, strengthening "always filter" to "MUST filter," or restructuring the workflow section. She reviews those recommendations, updates the Skill, and retests with Claude B on similar requests.